**Where the secret and the routing `id` of an MCP webhook come from**

Two values tie a webhook delivery to its subscription, and they originate on opposite sides. The secret, prefixed `whsec_`, is generated by the client SDK, which registers it (or the input it is derived from) with the gateway before subscribing. The routing `id` is derived by the server and arrives in the subscribe response. The call that exchanges them is `events/subscribe`, sent with `delivery: {url, secret}`. This is webhook mode as laid out in the non-normative SDK guidance of MCP SEP-3415, the Events extension created 2026-10-05.